Turning a pile of documents into a checked, tidy wiki takes four roles. Extractors each receive a batch of documents and flag gaps, and a resolver then takes on the top gaps among those flagged. In the consolidation that follows, analyzers compare what was filed with the documents, and an organizer cleans up the wiki as a whole. All of it happens inside a single Claude Managed Agents session, as a single dynamic workflow described in a single message. This is the build step of the knowledge-wiki quickstart in the anthropics/claude-quickstarts repository.